Approval/denial recommendations and risk scores for a loan application or investment proposal are the output of an illustrative system in Anthropic's "Building Effective AI Agents" guide. To produce them, a risk aggregation and decision engine weights four assessments by institutional policy. Those assessments come from credit, market, operational and regulatory compliance agents that work concurrently, each with its own tools, on information gathered by a data aggregation agent. The guide presents this hypothetical financial institution scenario as its example of a multi-agent parallel workflow, titled financial risk assessment.